Volunteers submit projects to a software-localization tool, and its agent extracts the interface strings. Some projects live on GitLab, others on Bitbucket or GitHub. The developer recently switched on package installs and is surprised that cloning from all three now works, though she never listed those sites.

This is expected in Claude Managed Agents (beta). Setting `allow_package_managers` to `true` in a `limited` cloud environment opens code hosts alongside the registries: `github.com`, `api.github.com`, `codeload.github.com`, `raw.githubusercontent.com`, `objects.githubusercontent.com`, `release-assets.githubusercontent.com`, `gitlab.com` and `bitbucket.org`. The field is `allowPackageManagers` in the Java and PHP SDKs and `AllowPackageManagers` in C# and Go. Anthropic maintains the host list and can change it.

The convenience carries a risk for this product. Submitted repositories are untrusted input, and a successful prompt injection could use one of these allowed hosts to copy files out of the sandbox.